**Q: I'm brand new to the Claude Agent SDK. Why does everyone talk about "tools" so much? Can't Claude just do the task?**

Tools are how the agent acts on anything. If an agent has no tools, Claude can only answer with text. It could describe a fix, but it couldn't open the file or apply the change. Once tools are available, Claude can read files, run commands, search code, and interact with external services.

You don't have to build the basics yourself. The Agent SDK, in both Python and TypeScript, includes the same built-in tools that power Claude Code, such as `Read`, `Grep` and `Bash`. Claude requests a tool call, the SDK runs it, and the result goes back to Claude for its next decision.